Every major product category gets its own compound annual growth rate (CAGR), eight to twelve detailed points with quantified drivers, growth assumptions by year and a statement of key risks, in a part totaling 1,000-1,500 words. Each major geographic region likewise gets a CAGR, supported by six to eight detailed points, in a part of 500-800 words. A third part of 500-700 words handles other key assumptions. The three together form the Projection Assumptions section in Task 5 of the initiating-coverage skill in anthropics/financial-services.